Bram runs a monorepo and tried to keep his Claude Code plugin's tests one level up, in a shared folder. On the command line the attempt failed. When he put the same path in the manifest, the run went ahead but used `evals/`.

A custom eval directory for `claude plugin eval` (Claude Code v2.1.269 or later) must be a relative path made of plain directory names, such as `qa` or `quality/evals`. Absolute paths and paths containing `..` aren't accepted, and the two settings react differently. As an `--eval-dir` value, such a path is an error. As the `experimental.evals` value in `plugin.json`, an unusable path prints a `Warning:` line and the run falls back to `evals/`.

Bram fixes it with a plain relative name:

```bash
claude plugin eval . --eval-dir qa
```